**Q: Our security team asked where the audit trail for Claude Code activity comes from and whether it can feed their tooling. What do I tell them?**

OpenTelemetry events are the audit data source for Claude Code activity, and you can send them to a Security Information and Event Management (SIEM) platform. Claude Code exports events over the logs/events protocol, separately from metrics, so telemetry has to be enabled and a logs exporter configured. A basic OTLP setup looks like this, shown with a local endpoint:

```bash
export CLAUDE_CODE_ENABLE_TELEMETRY=1
export OTEL_LOGS_EXPORTER=otlp
export OTEL_EXPORTER_OTLP_PROTOCOL=grpc
export OTEL_EXPORTER_OTLP_ENDPOINT=http://localhost:4317
```

To confirm that events arrive, submit a prompt and look for the `claude_code.user_prompt` event.